Someone looking for agent skills aimed at Qdrant vector search can find them in the Claude plugin marketplace. Qdrant built a plugin for that purpose, with coverage that includes performance optimization, monitoring and version upgrades. The plugin is called Qdrant Skills, the marketplace credits it as "Made by Qdrant", and the address of its page is claude.com/marketplace/plugins/qdrant-skills.